**Q:** Someone changed the custom headers that get sent to our Inference hooks endpoint. Can I recover the old header values from the activity log?

**A:** No. Header values are write-only, and the Claude Compliance API activity feed (`GET /v1/compliance/activities`) does not record them. Only the names are available. The `inference_hooks_config_updated` activity, recorded when the organization's Inference hooks configuration is created or updated, has an `extra_header_names` array. It lists the names of the custom HTTP headers attached to every Inference hooks request after that change.

The field is `null` when the update did not change headers. A `null` therefore tells you that this particular update left the headers alone, and it does not tell you that no custom headers are configured.